`disableWorkflows` stopped blocking certain reviews in Claude Code 2.1.285. Code Review's pull request reviews and `/ultrareview` run even when the setting is on. There is one exception: they do not run if the machine performing the review has the setting applied by its own administrator, through MDM or the managed-settings file.